**The tool runner as a source of OpenTelemetry spans**

The tool runner, which runs tool uses for an application built on the Anthropic SDK, is covered by the SDK's stable OpenTelemetry support. Each tool use that it runs can get its own span, meaning one traced operation. These tool spans come on top of the request spans, of which the SDK can emit one for every request it sends. Both kinds can be viewed in an observability platform, inside the application's traces.